A turn, in Anthropic's example Python loop for keep-tail compaction on the Claude API (beta), means one `user` message together with the `assistant` reply to it. Each turn is therefore two messages. With two turns kept verbatim, the history is split four messages from the end, and the kept portion begins with a `user` message.

```python
KEEP_TURNS = 2
split = -2 * KEEP_TURNS  # -4
older, recent = history[:split], history[split:]
```